**Users of my app upload screenshots of error dialogs. Can Claude look at those directly?**

Yes. The Claude Platform feature is called vision, and it lets Claude read and analyze images that you send to it. Your app passes the screenshot to Claude, which can read what the dialog says and analyze what it shows.

Image input isn't limited to one model. All current models support text and image input: Claude Fable 5.2, Claude Opus 5.6, Claude Sonnet 5.6 and Claude Haiku 5.5. Their output is text, so for your screenshots you send an image and receive a written answer about it.